Producing a Word, PDF, PowerPoint or Excel document, analyzing and visualizing complex data, following one company's own workflows and branding, and automating a business process that calls for domain expertise are four different jobs. Anthropic's Claude Skills Cookbook attributes all four to one feature. According to the cookbook, Claude handles them by discovering and loading Skills, which are organized packages of instructions, executable code and resources.